Tool call string parameters are the text values that a Claude model supplies when it calls a tool. Claude 4.5 and later models, Claude Haiku 5.5 included, keep any trailing newlines in these values. Code migrating from Claude Haiku 3.5 or Claude Haiku 3 must allow for that if it matches the strings exactly. One way in Python:

```python
value = "report.txt\n"
value == "report.txt"               # False
value.rstrip("\n") == "report.txt"  # True
```